**Planning memo: moving our PHP billing app to Claude API version `2026-10-21`**

To the backend team,

Our application calls Claude through the Anthropic PHP SDK, and the installed release predates 1.0.0. We want our requests on API version `2026-10-21`. This memo explains what kind of work that is.

Each request to the Claude API runs against an API version. With the PHP SDK, the package determines it: requests use the API version that was current on the release of the SDK's major version. Since 1.0.0 is the first release to use `2026-10-21`, our pre-1.0.0 install is not on it today.

The task is therefore a dependency upgrade across a major version. That is the SDK's route to any new API version, so later API moves should be scheduled the same way, as major upgrades of the package.

The proposed steps are:

1. Read Anthropic's guide "Migrating to API version 2026-10-21", which covers how to upgrade.
2. On a branch, raise the Composer constraint to the 1.x line:

```bash
composer require "anthropic-ai/sdk:^1.0"
```

3. Run the test suite against every code path that calls Claude, then merge.

Two names will come up during the work, and they are easy to mix up. Composer and Packagist know the library as `anthropic-ai/sdk`. Anyone who wants to read its code should open the GitHub repository `anthropics/anthropic-sdk-php`. The owner is spelled `anthropic-ai` in one place and `anthropics` in the other, and only the repository name ends in `-php`.